**Detecting protocol support without version numbers**

When a program that drives Claude Code through `claude -p` and `stream-json` output needs to know whether a protocol behavior is implemented, comparing version strings is the wrong test. The better one is to look for the behavior's name, for instance `interrupt_cancel_queued_v1` or `interrupt_receipt_v1`, in a list that Claude Code reports about itself. That list is the `capabilities` string array on the `system/init` event. It is optional, so it may be missing, and unfamiliar entries in it should be ignored.